**Steering how many agents a dynamic workflow uses**

A Claude Code user who wanted dynamic workflows to involve generally fewer or more agents gained a way to say so in version 2.1.202, released July 6, 2026. The preference covered small, medium or large agent counts and guided Claude without being enforced, which means it could not be relied on as a ceiling. It was set by running `/config` and changing the option named "Dynamic workflow size".